An investigational pharmacist worries that some drugs people take outside a trial could clash with the product being tested, and he needs a starting list of what to rule out. In Anthropic's GitHub repository anthropics/healthcare, the clinical-trial-protocol skill has protocol Section 6.6 name the specific drugs or drug classes not allowed during the study.

It gives four examples, three of them with conditions. Other investigational agents are prohibited. Chemotherapy is prohibited unless it is specified as a combination. Immunosuppressive agents are prohibited, with exceptions specified for managing immune-related adverse events. Strong CYP450 inhibitors or inducers are prohibited if drug-drug interactions are expected. A placeholder also calls for listing specific drugs relevant to the intervention.

For people who took such drugs previously, the protocol should specify a washout period before enrollment. The skill sets no fixed length, so the protocol states one for the trial at hand.